From an application developer's seat, a gateway that trims old messages or adjusts tool definitions may be invisible: the code sends one conversation and the Claude API receives another. With Claude models that have preserved thinking, those edits alter the developer's history, and the developer might have no means of repairing them. Code that handles other people's requests should therefore not swallow the failure. What it surfaces is the 400 error from the prefix check, the API's test that context ahead of a thinking block hasn't changed.